**I need to shrink my Claude app's eval set. Should I just take a random sample?**

Choose by signal instead. The approach is to trim to the discriminating cases, the ones that can show a difference between versions of the app. Using results from the pilot (the initial trial run), rank the cases on measures such as:

- cross-rep score variance, or how much a case's score changes across repetitions
- distance from the median score
- judge disagreement

Keep the top K from that ranking. Cases that always pass or always fail cost tokens on each round of iteration and tell you nothing from one round to the next. The full set still has a role: run it once on the baseline and once on the winner at the end.